Back from a week of leave, an IT manager opens the migration project's Slack channel and finds days of messages. She has a steering call in the afternoon and needs to know what is stuck.

A one-time status update from Claude Tag pulls status spread across all that scroll into one digest. She asks in the project channel:

```text
@Claude where are we on the migration? What's blocked and on whom?
```

The digest comes back in the thread and covers what moved, what's blocked, and on whom. Claude builds it from the channel history plus any connected trackers, such as Linear, Jira, or Asana. With no issue tracker connected to the channel, the digest reflects channel history only.